**Q: I just started with Anthropic's small-business plugin and haven't set up anything about how I write. If I don't hand over samples, the ticket-deflector skill just writes plainly and tells me so, right? It won't make up a personality for me?**

That's right. The skill normally has Claude draft from the voice profile stored in `../../../shared/voice-profile.md`. When that file holds no profile yet, the skill tells Claude to follow the file's "When there is no sample" instruction and ask you for three emails you were happy with. If you decline, or simply have nothing handy, the instruction is to write plainly and say the draft is un-voiced, meaning it isn't matched to your style, rather than invent a personality.